**Q: My Zoom Team Chat bot will add reactions, mark messages as read, and pull whole threads. I figured the `user_message` scopes would cover all of that?**

Each of those three endpoints is listed with a dedicated scope instead. The granular OAuth scope reference in the Zoom plugin of Anthropic's knowledge-work-plugins repository pairs reacting to a chat message with `team_chat:update:message_emoji`. Marking a message read or unread goes with `team_chat:update:message_status`. Retrieving a thread goes with `team_chat:read:thread_message`.

Reactions and read status are both update actions, and thread retrieval is a read action. All three have an admin form as well:

```
team_chat:update:message_emoji:admin
team_chat:update:message_status:admin
team_chat:read:thread_message:admin
```